**I read through the investigation-query skill file in claude-for-legal and it's really short. I assumed it held all the rules for querying a log, but is the detail somewhere else?**

The detail lives in a separate reference skill. The `investigation-query` skill in the Employment Counsel Plugin (employment-legal) of Anthropic's claude-for-legal repository instructs Claude, as its first step, to load the `internal-investigation` reference skill and run that skill's Mode 3 (Query). The detailed log-query process, the citation rules and the gap-flagging templates are all kept in `internal-investigation`, and `investigation-query` says to load it before doing substantive work. The short file adds two instructions of its own: cite log entry IDs, and say explicitly when the log has nothing relevant.